The public library's kiosk software, written in Java, is getting a "what should I read next?" screen. Its maintainer has pasted in a Claude call, and the editor underlines every class name because the imports are missing.

The Anthropic Java SDK keeps the client and the message types in two different packages. The client class is `AnthropicOkHttpClient`, from `com.anthropic.client.okhttp`, and `fromEnv()` creates an instance. `Message`, `MessageCreateParams` and `Model`, the types used for requests and responses, all belong to `com.anthropic.models.messages`.

```java
import com.anthropic.client.okhttp.AnthropicOkHttpClient;
import com.anthropic.models.messages.Message;
import com.anthropic.models.messages.MessageCreateParams;
import com.anthropic.models.messages.Model;

static void main() {
    var client = AnthropicOkHttpClient.fromEnv();
}
```

No key has to appear in the kiosk's code. The SDK reads `ANTHROPIC_API_KEY` automatically, and when that variable isn't set, it uses the credentials from `ant auth login`. The Java quickstart setup requires JDK 25 or later.